The Anthropic SDKs include automatic retries for `429` errors from Claude fast mode (requests with `speed: "fast"`). By default, an SDK retries up to two times, and before each attempt it waits for the delay given in the response's `retry-after` header. That wait is typically short, because fast mode rate limits use continuous token replenishment. Once capacity is available, requests succeed.